Enterprise Frontier Safeguards (EFS) is a beta offering from Anthropic, and it is one of the ways an organization gets access to customer-managed encryption keys. Its availability is governed by the organization's agreement with Anthropic. Examples of such an agreement are the Internal use only terms, the Commercial Terms of Service (https://www.anthropic.com/legal/commercial-terms), and the Service Specific Terms (https://www.anthropic.com/legal/service-specific-terms).